**Before and after: four default behaviors that Claude Code 2.1.318 changed**

Some changes in Claude Code 2.1.318 (November 4, 2026) altered what happens without any new setting being turned on. Each is described here with what, if anything, a user can do about it.

**Permissions for new Managed Agents.** The command `/claude-api managed-agents-onboard` was changed to give a new agent's built-in tools the `auto` permission policy by default. A quickstart template's MCP tools received the same default. The policy is labeled "Judge risky actions", and the default matched the Claude Console. A user who does not want it can say "run without asking" to opt out.

**The IDE extension.** Starting Claude Code in an IDE terminal used to install or update the extension. After this release it no longer did so. Two routes remained: `/ide` run from a terminal outside the IDE, and the extensions view of the editor.

**Mod attachments.** Content that a mod attaches at `prompt.submit` previously went out as a system message. The release kept it in the user's turn instead, which matters to authors who wrote a mod for the older placement.

**Resuming older conversations.** A fix shipped in 2.1.288 preserved the model's earlier thinking on resume for conversations started on 2.1.286 or earlier. That fix was removed in 2.1.318. Anyone returning to a conversation from those versions should know that its earlier thinking can be dropped.